The `policy-monitor` skill in the `privacy-legal` plugin of Anthropic's claude-for-legal repository has two modes: a weekly sweep for policy drift, and a direct query about a proposed new practice. The sweep works only if an outputs folder has been configured, and that folder is set during setup. Direct-query mode works without the folder. The skill's command is:

```
/privacy-legal:policy-monitor
```